**First time seeing a `removed` block in our Claude Tag Terraform. What do its parts mean?**

It's how Terraform stops managing a Slack channel while the channel stays in Claude Tag:

```hcl
removed {
  from = anthropic_beta_claude_tag_slack_channel.incidents

  lifecycle {
    destroy = false
  }
}
```

`from` holds the address of the resource being released, here the channel resource named `incidents`. The `destroy = false` line inside `lifecycle` is what keeps the channel from being removed. This block replaces the channel's resource block, and it takes effect at the next `terraform apply`. Any `anthropic_beta_claude_tag_bundle_target` resources for the channel, which attach Claude Tag Bundles, need the same treatment separately. The Claude Tag API behind these resources is a beta for Claude Enterprise organizations only.